**Q: Once I've written a supervisor guide for the legal-clinic plugin, what does it actually change for my students?**

A: The build-guide skill in Anthropic's claude-for-legal repository calls the guide the dial that turns student-facing skills from "get the work done" into "teach the student to do the work." According to the skill, every student-facing skill in the plugin reads the guide before producing output, with four effects. Intake asks the questions you want asked. Drafting skills pick a pedagogy posture, which is assist, guide or teach. Review gates route the items you care about to you. Cross-plugin checks wrap skills from other plugins in a supervision layer.